The Zoom plugin's Meeting SDK Windows runbook, part of a partner-built Claude plugin, sets out four stages under "Confirm Lifecycle Order":

1. Initialize the SDK and register event handlers.
2. Authenticate the SDK session/token.
3. Join or start the meeting or webinar with role-appropriate credentials.
4. Handle in-meeting events and network/media state updates.

A developer compares a Zoom Meeting SDK app on Windows against this sequence before deep debugging.